The Artifacts page, in Claude's sidebar, holds every artifact you make. An artifact is work such as a doc, deck or design that Claude builds beside your chat and keeps on its own page. Where you started it makes no difference, whether on the web, in the desktop or mobile app, or in Claude Code. It is saved to this page, and you can reopen it from any device.